**Too slow at standard speed, double the price when fast**

The example phone line, judged on p90 time to first token, and the example chat agent, judged on p50 time to last token, both needed more speed than Opus 5.5 delivered at standard speed. That configuration was therefore excluded from the final test in the Claude Cookbook's Claude API latency guide (November 2, 2026). Opus 5.5 stayed in the running through a setting that made it much quicker while doubling its price, which is fast mode.